Compare two jobs for a Claude Managed Agents (beta) agent. In the first, one clearly bounded subtask should go to a specialist with its own system prompt and tools, or to a cheaper worker. In the second, the same step repeats across hundreds of records and should be done in parallel to finish sooner. The first job calls for a roster, declared in `subagents.predefined_agents`. The second calls for a dynamic workflow, an agent-written program that the server runs in the background, enabled under `workflows`. Both live in the `multiagent_20261001` block; Amazon Bedrock offers only `coordinator`, without workflow runs.